**Q: Client asks my MCP server for a tool name that doesn't exist. `isError: true` or a real error response?**

Return an MCP error response. In Model Context Protocol (MCP) version 2026-07-28, three kinds of problem with a `tools/call` request should be reported at the protocol level rather than as a `CallToolResult` with `isError: true`: errors in finding the tool, an error indicating that the server does not support tool calls, and any other exceptional conditions. An unknown tool name falls under the first kind.

The `isError` flag serves a different case, namely errors that originate from the tool itself. Those SHOULD go inside the result object so that the LLM can see the failure and self-correct.